An `allowed_domains` entry does not make a URL openable by `web_fetch` in Claude Managed Agents (beta); nothing in the agent's configuration counts as a URL source. The tool also disregards URLs found only in the system prompt, Claude's own output, output from `bash` or other sandbox tools, an MCP tool result, or a file attached to a user message. When the agent has to fetch a URL that has not yet appeared in the session, send that URL in a user message.